To work out which repository a Claude Code session belonged to from its OpenTelemetry metrics and events, the data needs the `vcs.*` attributes. Claude Code leaves those attributes off by default. On v2.1.269 or later, you turn them on by setting the environment variable `OTEL_METRICS_INCLUDE_REPOSITORY` to `true`, for example under the `env` key of a settings file:

```json
{
  "env": {
    "OTEL_METRICS_INCLUDE_REPOSITORY": "true"
  }
}
```